Hearings, limitation dates, and offers close to running out are the items Claude flags when a lawyer supplies a list of matters along with recent activity on them. In the same pass, every matter is sorted according to its stage and given a named next step. Anthropic describes this on its Claude for legal teams page as the artifact for viewing open matters and next steps. It belongs to the set of legal artifacts, the ready-to-use tools that teams can ask Claude to tailor.